**Q: Can I dodge the result-ordering error with async tools by splitting things up? Plan: one user message with my text, then a second user message with just the late result.**

A: No. The Claude Messages API merges consecutive `user` messages, so those two are treated as one, with your text at the front. A late result is a `tool_result` block sent after an async call's first result, which had `status: "running"`, and it has to precede other content. Text or an image in the `user` message directly before it counts as coming first. The split request therefore returns the same 400 `invalid_request_error` as the unsplit one, with `` `tool_result` blocks must come before other content `` in its message. Put the text after the `tool_result` blocks, or leave it out.